**What order do things happen in with Claude Managed Agents? I'm sketching my first Java integration and don't know whether the session or the agent comes first.**

The agent comes first. A session needs an agent that already exists, so creating the agent is the required step before any session. With the Anthropic Java SDK, the in-code call is `client.beta().agents().create()`:

```java
var agent = client.beta().agents().create(AgentCreateParams.builder()
    .name("Coding Assistant")
    .model(BetaManagedAgentsModel.of("claude-opus-5-6"))
    .system("You are a helpful coding assistant.")
    .build());
```

After that, `client.beta().sessions().create` can refer to it with `.agent(agent.id())`. The agent is persistent, so this first step is done once, during setup, and the stored ID serves every later session.